# Troubleshooting a reconciliation task in Claude Cowork

Cowork is a workspace in Claude. The entries below cover a bank reconciliation started from the Claude Desktop app.

**Claude has no bank statements or chart of accounts to work with.**
Cowork needs to be given the files. In a Cowork session in Claude Desktop, choose **Work in a folder** in the chat bar to grant access to the folder of financial files. The **+** button adds files individually.

**Local files became unreachable partway through.**
Check whether Claude Desktop is still open. For a task started there, the app is the route to your local files, and Claude reaches them while the app is open.

**You assumed the files were handled entirely on your computer.**
They are not. Claude gets to local files through the desktop app, but the files it uses are processed on Anthropic's servers.

**It is unclear which documents the matching is based on.**
Look at the **Context** panel in the sidebar, which shows the source files Claude is referencing.

**You cannot find the journal entries spreadsheet.**
Files that Claude creates are listed in the sidebar's **Outputs** panel as they are generated.

**The reconciliation is still running and you have other work to do.**
Waiting is unnecessary. Open a new session from the sidebar and continue with the other task while Cowork reconciles.

**A grey dot has appeared in the sidebar.**
The dot signals that the running task needs your attention, so return to the reconciliation session.